A general counsel told setup that only approved publishers should be installed, and she sees that policy in her profile. She asks whether that note is what actually stops unapproved installs. In the `legal-builder-hub` plugin (anthropics/claude-for-legal), it isn't. The `/legal-builder-hub:skill-installer` command does not take its gate from the CLAUDE.md profile. Before fetching anything, it reads this file:

```
~/.claude/plugins/config/claude-for-legal/legal-builder-hub/allowlist.yaml
```

For that reason the `cold-start-interview` skill tells Claude to write the allowlist to `allowlist.yaml` itself. If the answer were recorded only in the profile, the installer would see an empty allowlist and fall back to permissive regardless of what she said, silently defeating what the skill calls the headline structural defense. The interview also summarizes the policy in the profile and tells her where the allowlist file lives.